**First C# SDK release on API version 2026-10-21**

*Which `Anthropic` NuGet version gets me `2026-10-21`? I'm on a 12.x build.*

Version 13.0.0 is the first release of the Anthropic C# SDK that uses Claude API version `2026-10-21`. A 12.x build doesn't use it, and a later update within 12.x won't change that. The reason is how the SDK picks its API version: requests use the one that was current when the installed major version was released, so reaching a new API version means taking a major upgrade, here to 13.0.0. Anthropic's guide titled "Migrating to API version 2026-10-21" explains how to upgrade, and it is worth reading before you change the package reference.